A new platform engineer inherits a configuration inventory for his company's Claude Enterprise organization and asks which entries about arrangements with Anthropic he should expect for that kind of organization. The Claude Compliance API answers through `GET /v1/compliance/organizations/{organization_id}/settings`. For Claude Enterprise organizations, the response reports these five settings:

- Claude Code zero data retention
- customer-managed encryption keys (CMEK)
- US-only inference
- the HIPAA configuration for Claude Code and Cowork
- the unified HIPAA configuration, `hipaa_full_configuration_enabled`

Each tells him whether the arrangement is in place at the organization level. He will also see the HIPAA compliance and Access Transparency settings, which are always included. The API zero data retention setting is the one reported for Claude Console organizations.